**The Agent tool's `name` and teammate launches in Claude Code**

An Agent tool call that includes a `name` launches a teammate whenever agent teams are enabled. Agent teams are experimental and are turned on with `CLAUDE_CODE_EXPERIMENTAL_AGENT_TEAMS=1`. There are two exceptions: the call is a fork, or it passes `isolation` on the call itself. Claude Code doesn't ask you to confirm the launch. Claude also names ordinary subagents on its own so that it can message them later, and those calls follow the same rule, so a team can form without your asking. Turn agent teams off if you want subagents instead.